**Our Anthropic telemetry destination has traces switched off. I assume that wiped its trace URL and size cap, so we'd have to set them up from scratch?**

No, those settings are still there. In the Anthropic Terraform provider, the `anthropic_beta_telemetry_destination` data source exposes `traces.enabled`, a Boolean that states whether the destination (an OTLP/HTTP endpoint for OpenTelemetry export) receives traces. When `enabled` is false, the destination keeps its other settings. The remaining attributes of the `traces` block are `content_mode`, `endpoint_url` and `max_content_bytes`, and turning traces off does not discard them. You can check the flag with an output:

```hcl
data "anthropic_beta_telemetry_destination" "example" {
  destination_id = "tdst_..."
}

output "receives_traces" {
  value = data.anthropic_beta_telemetry_destination.example.traces.enabled
}
```